# Troubleshooting MCP Conformance Results for SDK Maintainers

The Model Context Protocol (MCP) conformance suite expresses the specification's normative requirements as executable assertions. The entries below draw on SEP-2484 (created 2026-03-27), the proposal that requires conformance scenarios for Standards Track SEPs that change observable protocol behavior.

**The requirements of an unreleased SEP do not seem to be tested.**
Check version negotiation. A new scenario targets the conformance repository's draft spec-version tag, and its requirements are exercised only if the draft tag can be negotiated as a protocol version. Two components need to recognize the tag: the conformance harness and the SDK being tested. Support in just one of them is not enough.

**The SDK was modeled on the reference implementation, yet it disagrees with a test.**
A reference implementation shows one valid interpretation and proves only that the feature can be built. It tells a maintainer working in another language, such as a Rust maintainer reading TypeScript, little about correctness. The conformance test defines what every implementation must do, so it is the target to implement against. Such a disagreement can also surface an ambiguity in the specification itself.

**The pass rate is 90% and the SDK is aiming for Tier 1.**
SDK tiers come from SEP-1730, the SDK Tiering proposal, which depends on conformance tests. Tier 1 demands a 100% pass rate and Tier 2 demands 80%. A 90% result clears the Tier 2 pass rate and falls short of the Tier 1 one.

**The project is not an official SDK.**
That is no obstacle to testing. The suite is open to any implementation: official SDKs, community SDKs and custom deployments may all run it and report a compliance percentage.